**I'm setting alerting expectations for our on-call team. How quickly do Anthropic's encryption key webhooks show up?**

Timing depends on traffic. If each workspace that uses the customer-managed encryption key gets about one Claude Messages API request a minute, organization webhooks (beta) usually deliver on this schedule:

- `external_key.failed`: within 30 minutes of someone disabling the key or removing Anthropic's access to it. Requests might still be succeeding when it lands.
- `external_key.recovered`: about 30 minutes after the key works again.

Quieter workspaces make both events slower. These are usual times and not guarantees, and either event might be missed, so have on-call also alert on the `cmek_key_disabled`, `cmek_key_network_blocked`, and `cmek_key_unreachable` errors.